# The 20-server limit when counting tokens

Twenty is the largest number of MCP servers that a single request to the Claude API's beta token-counting endpoint, `POST /v1/messages/count_tokens`, can declare. A developer whose request uses MCP servers includes their definitions as an array in the body, and a request that uses none can leave the array out because it is optional. The parameter that holds this array is called `mcp_servers`.